**Q: Our MCP Working Group has a dispute between people from competing companies. I read the Contributor Ladder and couldn't find the detailed procedure. Where is it, and what if the decider works for one side?**

SEP-2148 (the MCP Contributor Ladder, created 2026-01-15) leaves that detail to its companion proposal. The detailed escalation procedure for Working Group and Interest Group disputes in the Model Context Protocol project is defined in SEP-2149 §1.5. SEP-2149 is titled MCP Group Governance and Charter Template, and it defines how those groups operate.

On your second concern, that procedure includes designating a Core Maintainer without shared organizational affiliation to resolve the issue.